**When someone joins my Zoom Video SDK web session, I think the join event hands me an array rather than one participant. Correct?**

Correct. In the Zoom Video SDK for Web, `user-added` fires when a participant joins, and its payload is an array, `ParticipantPropertiesPayload[]`. The same array type comes with `user-removed` (a participant left) and `user-updated` (a participant was updated). The fourth session event, `connection-change`, signals that the connection state changed and carries a `ConnectionChangePayload`. Subscriptions use `on(event, callback)` on the `VideoClient`:

```typescript
const client = ZoomVideo.createClient();
client.on('user-added', (participants) => {
  // participants: ParticipantPropertiesPayload[]
});
```